Two endpoints in a real-estate listing service call Claude without streaming, and their waiting limits don't seem to match. One writes long neighborhood guides with a large output allowance, while the other writes captions with `MaxTokens = 1024`. Nobody configured a time limit for either.

The difference comes from a default in the Anthropic C# SDK. A non-streaming request times out after 10 minutes, unless `MaxTokens` is below 20,000. Under that threshold the default timeout is shorter and can go as low as 30 seconds. The caption endpoint falls into the shorter range.

A team that wants one known limit can set the `Timeout` option, a `TimeSpan`, for the whole client:

```csharp
using System;
using Anthropic;

AnthropicClient client = new() { Timeout = TimeSpan.FromSeconds(42) };
```

This client uses a custom 42-second timeout in place of the default.